**Synapse.org connector for Claude**

The Synapse.org connector, offered in Claude for Life Sciences, covers three tasks. Researchers can discover biomedical data across all of Synapse, and they can see the structure of projects. The third task, retrieving information on their data assets, is for authorized users. It is grouped with the connectors for scientific research and discovery.